**Q: I'm porting an app from Anthropic's Claude API to Amazon Bedrock. I insert system-role messages midway through the conversation to update instructions. That carries over unchanged, I assume?**

It doesn't carry over. On Anthropic's Claude API, some Claude models support mid-conversation system messages, where you add a message with the `system` role to the `messages` array instead of changing the top-level field. That feature isn't available on Amazon Bedrock.

On Bedrock, set system instructions through the top-level `system` parameter on each `converse` call, as in this Python example:

```python
response = client.converse(
    modelId=model_id, 
    messages=messages, 
    system=[{"text": system_prompt}]
)
```

Here `client` is the Amazon Bedrock client, `model_id` identifies the Claude model and `system_prompt` holds your instructions. You can change that value between requests, but not partway through a single `messages` list.